A developer who runs Claude Code through Microsoft Foundry, Amazon Bedrock, Claude Models on Google Cloud (Google managed) or another third-party cloud platform produces sessions that the Compliance API session endpoints will not return. The same is true when Claude Code authenticates with a Claude Console Developer API key. Sessions on a user's machine are recorded while that user is signed in with a Claude Enterprise account and the organization has the Compliance API enabled, which are the conditions of local session capture.